**`allowNestedModelAccessUnderForceLogin` and `--nested-model-access`**

The `allowNestedModelAccessUnderForceLogin` setting and the `--nested-model-access` flag are the two Claude Code controls related to the message `Not using the self-hosted runner's model access`. The first is a setting and the second is a flag. When Claude Code shows that message, which says that the self-hosted runner's model access is not being used, check both of them.